Before writing a renderer for a community choir's scheduling tool, a developer wants a full list of what can come back when Claude runs code to sort rehearsal dates. The first draft expects one block of prose.

A response that uses the Claude API code execution tool, which runs code in a sandboxed container, is a sequence of interleaved text and tool result blocks. The renderer should expect these types:

- `text`: Claude's explanation
- `server_tool_use`: what Claude is doing
- `bash_code_execution_tool_result`: code execution output
- `text_editor_code_execution_tool_result`: file operation results
- `code_execution_tool_result`: code execution output that appears only in some requests

The last type is possible when another tool in the request lists code execution in its `allowed_callers`, as `web_search_20260209` and later versions do by default.